# Briefing: What an MCP App Widget Must Ask the Host to Do

**Background.** MCP app widgets render inline in chat inside a sandboxed iframe. According to `apps-sdk-messages.md`, a reference in the `build-mcp-app` skill of Anthropic's `mcp-server-dev` plugin (GitHub repository anthropics/claude-plugins-official), they are built with `@modelcontextprotocol/ext-apps`. That package gives the browser the `App` class and gives the server `registerAppTool` and `registerAppResource`. Widget, host and server exchange messages both ways, and the messaging is persistent. Three actions go through the host, the application that mounts the iframe.

**Links.** The sandbox stops `window.open()` and `<a target="_blank">`, which makes `app.openLink({ url })` required for any outbound navigation. It opens a new browser tab.

```js
await app.openLink({ url: "https://example.com/cart" });
```

An anchor already in rendered HTML needs a click listener that calls `e.preventDefault()` and then `app.openLink({ url: e.currentTarget.href })`.

**Downloads.** Direct `<a download>` is blocked as well. The replacement is `app.downloadFile({ name, mimeType, content })`, whose `content` is base64. For CSV text held in `csv`, set `mimeType: "text/csv"` and encode with `btoa(unescape(encodeURIComponent(csv)))`.

**Display mode.** `app.requestDisplayMode({ mode })` asks for `"inline"`, `"pip"` or `"fullscreen"`. Consult `getHostContext().availableDisplayModes` first, and keep the control hidden when the mode is not on offer.

```js
if (app.getHostContext()?.availableDisplayModes?.includes("fullscreen")) {
  expandBtn.hidden = false;
  expandBtn.onclick = () => app.requestDisplayMode({ mode: "fullscreen" });
}
```

The host's answer comes as an `onhostcontextchanged` event with a new `displayMode` and `containerDimensions`, at which point the widget re-renders at the new size.